**Required and optional fields in SKILL.md frontmatter**

The frontmatter of a SKILL.md file is the YAML block that configures an Agent Skill. Two of its fields are required: `name` and `description`. A skill works with just those two. Other fields, including `allowed-tools` and `model`, are optional additions. The agent skills open standard defines the core frontmatter fields, and Claude Code adds a few of its own on top of that standard, with `model` being one of them.